Your job role, the people you work with, the places in your life, your preferred way of communicating, your coding style, the state of a project in progress: these are the kinds of details people would otherwise repeat at the start of each chat. In the Claude apps, the memory feature is what retains them, along with technical preferences, working style and broader professional context. To help keep users safe, this feature is subject to safeguards and evaluations from Anthropic.